The response to a single Create a plugin or Create a version request in the Claude Plugins API indicates whether the upload was stored.

| Response | Stored? | Action |
| --- | --- | --- |
| `400`, `401`, `403`, `413` | No | Fix the cause. |
| `429` | No | Wait for `retry-after`, then resend. |
| `503` with `error_code: "registration_pending"` | Yes | Run the registration again. |
| Other `5xx`, or no response | Possibly | Check what was stored. |

These readings cover one request only, and SDK retries can send several per call.